# How to manage messages, transcript views and terminal tabs in Claude Desktop

These steps rely on changes from Claude Desktop v1.49585.0 (2026-09-08) and v1.52386.0 (2026-09-10).

**Add a message while Claude is replying.** Send it as usual. From v1.52386.0, such messages waited in the conversation and looked like sent messages. To move the first waiting message ahead, choose Send now, which stops the current reply and sends that message next.

**Interrupt immediately.** Press Cmd/Ctrl+Enter. The message goes out right away and interrupts the current turn.

**Keep writing after the 5-hour limit in Code.** Messages held after you hit the limit no longer need a manual send: v1.49585.0 added automatic sending when the limit resets. Until then you can edit them, cancel them, or send them early.

**Pick a default transcript view for Code sessions.** v1.52386.0 added two ways to set it:

1. Open Settings > Claude Code and choose Normal, Thinking, or Verbose for new sessions.
2. Open a session's Transcript view menu and make the current view the default.

The choice syncs between the desktop app and claude.ai, so setting it once covers both.

**Check a terminal tab before closing it.** v1.49585.0 made terminal tabs in Code show when a command is still running and ask before such a tab closes. If the shell crashed or was killed, the tab stays open with a Restart option, where it used to close silently along with its output.